Ten years of city council minutes sit in a local newsroom's archive as PDFs, and a developer there wants Claude to pull the votes out of each one. Her first script loops over the folder and makes one API call per file, which is a clumsy fit for thousands of documents.

The Message Batches API is the Claude Platform tool for processing PDFs at high volume. It accepts many PDF requests in a single call. She builds a list with one entry per set of minutes, each holding the document and her question, and submits the list together. In the Python SDK, the call is `client.messages.batches.create(requests=[...])`.

Batches run asynchronously, so her script submits the work, checks progress, and retrieves the results once processing ends.